Four contractors have each added a feature to a marina's berth-booking assistant, and now a single request to Claude Opus 5.5 differs from its predecessor in several old places at once. The current maintainer planned one task per category of bug.

For a harness that grew over time, several causes on one request is the usual case under preserved thinking, the Claude API check that ties each `thinking` block to the `system` prompt, `tools` and messages before it. Categories, or patterns, are then the wrong unit of work. The right one is the attribution line, a single edit printed by `prefix_diff.py`. The steps:

1. Run `prefix_diff.py` on each conversation's first-break pair, the two requests between which it first broke.
2. Rank the lines it prints.
3. Fix every line as a separate diff.

The API's own response cannot replace step 1, since it reports only the earliest edit.